The retry rule for Inference hooks deliveries (Claude Enterprise only) has one trigger: Anthropic's connection attempt to your AI security server fails. Anthropic then waits 100ms and tries exactly once more. The second attempt is the same delivery, so the `webhook-id` header, which uniquely identifies a delivery, and the signature are both unchanged. Any exchange in which the server has responded is final and is not sent again.